The `ai-readiness` skill in Anthropic's anthropics/financial-services repository has Claude pull quarterly updates, board decks and financials once it is connected to the portfolio data. From these, Claude extracts five things for each portfolio company: its sector, revenue, headcount by function, the tech stack mentioned, and any AI or automation initiatives already in flight. If the user provides only one company, the scan still runs, but the cross-portfolio ranking is skipped.